# Upgrade memo: Claude Code 2.1.176 to 2.1.183 for an infrastructure repository

This memo covers a team that runs Claude Code through Amazon Bedrock in a repository with per-service `.claude/` directories.

**Credentials (2.1.176, June 12, 2026).** Bedrock credentials supplied by `awsCredentialExport` became cached until their `Expiration`. The former fixed cache period of 1 hour was dropped.

**Per-service configuration (2.1.178, June 15, 2026).** Skills stored in nested `.claude/skills` directories started loading during work on files in those locations. A nested skill whose name clashes with another shows up as `<dir>:<name>`, leaving both usable. Agents, workflows and output styles follow a different rule: on a name collision, the one nearest the working directory takes effect. Project-scope workflow saves go to the closest `.claude/workflows/` that already exists. Review duplicate names across services with both rules in mind.

**Auto mode (2.1.183, June 19, 2026).** This release blocked `terraform destroy`, `pulumi destroy` and `cdk destroy` in auto mode unless the user asked for the specific stack, so a teardown request should name the stack. Four git commands became blocked when the user had not asked to discard local work:

```
git reset --hard
git checkout -- .
git clean -fd
git stash drop
```

`git commit --amend` became blocked whenever the commit was not made by the agent in the current session.

**Model notices (2.1.183).** A warning was added for a requested model that is deprecated or automatically updated to a newer one. Models set in agent frontmatter are covered as well, which matters for service-level agent definitions. Jobs that use print mode (`-p`) receive the warning on stderr.